**My code review of the Acme Insurance sample for Claude (Python) turned up `" ".join(...)` at the bottom of the prompt pieces. What exactly gets glued together there, and is the persona included?**

Five string constants go in, separated by a single space:

```python
TASK_SPECIFIC_INSTRUCTIONS = " ".join(
    [
        STATIC_GREETINGS_AND_GENERAL,
        STATIC_CAR_INSURANCE,
        STATIC_ELECTRIC_CAR_INSURANCE,
        EXAMPLES,
        ADDITIONAL_GUARDRAILS,
    ]
)
```

Those are the company overview, the two product descriptions, the sample conversations, and the rules. The persona is absent. `IDENTITY`, the string that begins "You are Eva, a friendly and knowledgeable AI assistant for Acme Insurance Company," is the system prompt and stays out of the list. Anthropic's advice for this customer support chatbot is to write the bulk of the prompt content in the first `User` turn, with role prompting as the only exception.